**Claude's final response to a Wolfram Alpha result**

Claude's final response in the Claude Cookbook Wolfram Alpha recipe (April 3, 2024; Python `anthropic` SDK; model set to `claude-haiku-5-5`) turns a lengthy tool result into a brief natural-language answer. The square root example shows the reduction clearly. Wolfram Alpha's text for "square root of 1764" listed the result 42, a number line, both roots (42 and -42) and a plot of the roots in the complex plane. Claude replied with one sentence: "So the square root of 1764 is 42."